**I run a small contract management product for law firms. Does Anthropic actually want outside vendors plugging into its Claude for Legal plugins?**

Yes. The CONNECTORS.md file in Anthropic's GitHub repository anthropics/claude-for-legal carries an open invitation. Anyone who builds or operates a legal data source, research tool, CLM (contract lifecycle management system), DMS (document management system), eDiscovery platform or practice management system is asked to contribute an MCP connector, meaning an MCP server that the plugins can call to reach the vendor's data. The stated reason is that "The plugins are at their best when connected to authoritative sources." Claude for Legal is Anthropic's set of reference agents, skills and data connectors for legal workflows, so a contract management product falls within the categories it names.